**Q: If I store an API key as an environment variable credential in a Claude API vault, I can fetch it back later when I lose my copy, right?**

No. The `secret_value` of an `environment_variable` credential is write-only and is never returned in responses. Its purpose is to be substituted into the agent's outbound requests, so keep your own copy if you will need the key again.

Creating one with the beta endpoint `POST /v1/vaults/{vault_id}/credentials` requires three fields: `secret_name` (the environment variable's name), `secret_value` (1 to 4096 characters, no control characters) and `networking` (the outbound hosts the secret is substituted on).

```json
{
  "auth": {
    "type": "environment_variable",
    "secret_name": "EXAMPLE_API_KEY",
    "secret_value": "YOUR_SECRET",
    "networking": {
      "type": "limited",
      "allowed_hosts": ["api.example.com"]
    }
  }
}
```